**Am I limited to a single vault?**

*I read vaults in Claude Managed Agents as one global keychain per app. My users each connect their own Notion account, so that worries me.*

There is no such limit. A vault is a credential store that Anthropic manages on your behalf, and you choose the layout: one vault per tenant or per user, or a single shared vault, depending on your application's model.

For users who bring their own Notion accounts, the per-user layout fits. Create each vault with `client.beta.vaults.create(...)`, add that user's credential, and name the vault in `vault_ids: ["vlt_..."]` when you create that user's session. A shared vault remains an option when sessions use the same credentials.